To hand Claude Code a GitHub issue or pull request by its number, set up GitHub access first. Either authenticate the gh CLI or add GitHub as a claude.ai connector. You can then send `read issue #312, implement the fix, and run the tests` to take an issue from reading through testing, or `review PR #247 and summarize what changed, then list any concerns` for a summary plus concerns. The prompt library files these under "Work an issue end to end" and "Review a pull request".